**Q: I'm new to sandboxing in Claude Code. If I block reads outside my project, my home folder is off limits, so will git forget my name and email?**

Normally it won't. Under the `permissions.blockReadsOutsideWorkingDirectories` block, Claude Code re-opens your global git configuration to sandboxed commands so `git` retains your identity and settings. That covers:

- `~/.gitconfig`
- the `config`, `ignore`, and `attributes` files in `$XDG_CONFIG_HOME/git`, which is `~/.config/git` by default
- files your global configuration points to with `[include]`, `[includeIf]`, `core.excludesFile`, or `core.attributesFile`

Credentials are treated differently: `~/.git-credentials` and `$XDG_CONFIG_HOME/git/credentials` remain blocked. One caveat for Linux and WSL2 is that a symlinked configuration file can stay unreadable at its own path, in which case `git` runs without it.